A procurement lead's company already uses an electronic signing service, and it is connected to her workspace. She asks how far the process can go without her building the request by hand.

The /signature-request skill in Anthropic's Legal Productivity Plugin handles this in its fourth step, Route for Signature. It refers to the signing service by the placeholder `~~e-signature`. If that tool is connected, the skill tells Claude to do four things: create the signature envelope or request, set the signing fields and order, add any required initials or date fields, and send it for signature.

These actions apply only when the tool is connected, and they follow the pre-signature checklist and the signing configuration. The skill also warns that documents should be verified to be in final form before they are sent, so the procurement lead confirms that first.